**Q: We're adding Claude as a sign-in option for our MCP connector. Where does the Claude button actually go?**

Your authorization server, the server that handles login and permissions for your connector, has two possible spots for it. The first is your login page, and a Claude button there is required. The second is a page that answers requests carrying the parameter `idp_hint=claude`, which Claude sends when someone chooses to sign in with Claude. That second page is optional, because you can send those people straight on to Claude's approval page instead.

Signing in with Claude is in beta, so endpoints, parameters, and behavior can change. The option is for remote connectors that have a Verified listing in the directory.